**After a teammate submits a credential through a setup link**

A credential sent in this way for a Claude Tag connector is held until an admin approves it, which can explain why Claude says the credential isn't usable. To release it, the admin opens **Notifications** or **Home** in admin settings, goes to the **Requests** tab, selects **Review**, and finishes with **Approve**. Until then, the request is listed as **Approval needed**.